A developer at a tutoring company has a Zoom meeting panel rendering inside the lesson page, and she wants to know the smallest set of values she must supply to get a student into the call.

The `zoom-meeting-sdk-web-component-view` skill, part of the partner-built Zoom plugin in anthropics/knowledge-work-plugins, answers this for the Zoom Meeting SDK Web Component View (`ZoomMtgEmbedded`), which embeds a Zoom meeting in a container element. It lists four required parameters for `client.join()`:

- `signature` (string): the SDK JWT, which comes from her backend.
- `sdkKey` (string): the SDK Key / Client ID.
- `meetingNumber` (string or number): the meeting number.
- `userName` (string): the display name.

```javascript
await client.join({
  signature: signature,
  sdkKey: sdkKey,
  meetingNumber: meetingNumber,
  userName: userName,
});
```

Only `meetingNumber` accepts two types. Other values, such as `password`, are needed only under particular conditions.